**Shrinking the request after the API writes a summary**

To upload just the summary instead of the old turns, a developer using the SDK thread helper for message threads (beta) builds a new thread by hand. The starting point is the helper's params (`thread.params` in Python), with `messages` replaced by one `assistant` message. Two cautions apply. The summary's `content` can be `null`, so check it first, and a `"refusal"` stop reason means that the call's messages were withdrawn and need resending. That single message contains only the `compaction` block, produced by token-threshold compaction on the Claude API, Claude Platform on AWS, or Claude in Microsoft Foundry.